**Agent teams in Claude Code: how token usage grows**

Agent teams are a Claude Code feature that spawns multiple Claude Code instances, called teammates. Each instance has its own context window, meaning its own body of text that Claude processes. Because the teammates do not share one window, token usage for the team scales with two things: the number of active teammates and how long each one runs. Adding a teammate raises consumption, and so does keeping an existing teammate working for longer.